**Where does the Zoom plugin for Claude send me for the official iOS Virtual Agent docs? I'm just getting started.**

The partner-built Zoom plugin in Anthropic's knowledge-work-plugins GitHub repository has a Virtual Agent skill, and that skill includes an iOS reference map. The map lists four core Zoom developer docs, all under `developers.zoom.us/docs/virtual-agent/ios/`:

- Get started: https://developers.zoom.us/docs/virtual-agent/ios/get-started/
- Integration scenarios: https://developers.zoom.us/docs/virtual-agent/ios/integration-scenarios/
- JavaScript events: https://developers.zoom.us/docs/virtual-agent/ios/javascript-events/
- Resources: https://developers.zoom.us/docs/virtual-agent/ios/resources/

The map file sits at `partner-built/zoom-plugin/skills/virtual-agent/ios/references/ios-reference-map.md` in the repository. The Zoom plugin itself is a Claude plugin for planning, building, and debugging Zoom integrations.